**The file spiffe-helper writes isn't an API key, so loose permissions are harmless, aren't they?**

They carry real risk. The file holds a JWT-SVID, the short-lived token that Idira Secure Workload Access (SWA) issues, and Workload Identity Federation exchanges it for an Anthropic access token. Whichever process can read the file is able to call the Claude API as your workload.

Restrict read access to the workload alone. The standard setup runs spiffe-helper as the same user as the workload, and on systemd hosts it creates the token directory with `RuntimeDirectoryMode=0700`. Once spiffe-helper is running, confirm that your workload can still read the `token` file in the configured `cert_dir`.